**Authentication option: Header (shared secret)**

**Header (shared secret)** is an **Authentication** choice for a Claude for Government connector, the link between Claude and a service's Model Context Protocol (MCP) server. It sends a fixed header, for example an authorization token, with every request. The value is stored securely and appears as `••••` after the administrator saves. Masking does not keep the value off members' apps, however: each member's app receives it.